**`may not be saved to your account` in Claude Code**

Claude Code can show a message containing `may not be saved to your account` after you change a push notification setting. The wording leaves open whether the new value was stored on your account. To confirm that the change was saved, check the same setting in the Claude mobile app.